At runtime, an Azure application that calls Claude can swap one credential for another. It first obtains a JSON Web Token (JWT) from Microsoft Entra ID, then presents it at `POST /v1/oauth/token` on the Claude API. The credential it receives has the form `sk-ant-oat01-...`, is short-lived, and is the one the application uses for its Claude requests. This exchange of an Entra-issued token for an Anthropic access token is Workload Identity Federation (WIF).